**Allowing a named host in Claude Tag can narrow access**

`GET`, `HEAD`, and `OPTIONS` are the only methods covered by default when a Claude Tag Bundle allows a named host. Any other method that was permitted solely by the environment is stopped once that allow entry exists, so allowing a host can remove access that sessions had before. This behavior belongs to the Bundle Domain, the allow or block entry that Create Bundle Domain adds to a Bundle in the beta Claude Tag API.